# Design note: CI authentication during a Claude Code move to Claude Enterprise

## Problem

Our developers will leave Claude Console by running `/login` in Claude Code and selecting the Claude Enterprise organization. Pipelines and scripts do not use `/login`, so automation needs its own plan.

## Options

**A. Keep Console for automation.** We retain a Console org and its API keys for CI and migrate only the interactive developer seats.

**B. Give CI an Enterprise credential.** Someone signed in to the Enterprise organization runs the command below, and we set the token it prints as `CLAUDE_CODE_OAUTH_TOKEN` in the CI environment.

```
claude setup-token
```

Whichever we pick, the current CI credentials stay until that option is in place.

## Reporting consequences

Under option A, CI traffic remains on Console API keys and shows up only in Console reporting. Under either option, analytics do not migrate. The Enterprise organization begins with a fresh reporting history, so Console analytics that feed historical dashboards must be exported before cutover. Jobs that call the Enterprise Analytics or Admin API need a new API key created in the Enterprise organization, because Console keys do not carry over.

## Effect on developer machines

`CLAUDE_CODE_OAUTH_TOKEN` is one of several values that override or bypass `/login`. The others to check are `ANTHROPIC_BASE_URL` and the `CLAUDE_CODE_USE_BEDROCK`, `_VERTEX` and `_FOUNDRY` flags. Developers should look for them before re-authenticating, and should also inspect the `env` block in `~/.claude/settings.json` and in each repository's `.claude/settings*.json` files, where credentials can be hiding.